Prefixed wrappers and `$defs` inlining are the fixes for the two cases that take extra work when MCP servers are wrapped as custom tools in Claude Managed Agents (beta). The wrapper handles a tool name exposed by two servers: you write it yourself, give it a prefixed name such as `hr_search`, and have it call the server's original `search`. Inlining handles schemas that a generator such as Pydantic has factored into `$defs`, and it must be done before the tool is declared.